**Effort and task budgets: depth and breadth**

The effort parameter and task budgets are complementary controls in the Claude Messages API. Effort sets how deeply Claude reasons about each step, so it tunes depth. A task budget (beta, supported models, header `task-budgets-2026-03-13`) sets how much total work Claude does across an agentic loop, so it tunes breadth. Both can appear in the same `output_config`, as in this Python value for a `claude-opus-5-6` request:

```python
output_config = {
    "effort": "high",
    "task_budget": {"type": "tokens", "total": 64000},
}
```